**Support thread: a 400 error after raising effort on Claude Opus 5**

*Question.* Our product-lookup agent calls the Claude API with Claude Opus 5 and `thinking: {"type": "disabled"}`. It worked at effort `high`. We changed effort to `xhigh` and now get a 400. What broke?

*Reply.* That pairing is invalid. Claude Opus 5 thinks by default, and thinking can be switched off only when effort, the setting that governs how much the model thinks, is `high` or lower. Disabled thinking with `xhigh` or `max` returns a 400 error. Either leave thinking on or go back to `high` or below.

*Question.* We disabled thinking to save tokens. Is there a better way?

*Reply.* Yes: keep thinking on and reduce effort. For most tasks, Claude Opus 5 with thinking enabled at `low` effort does better than with thinking disabled at similar cost. This is also the primary mitigation for two occasional side effects of disabled thinking. One is internal XML tags in the visible reply. The other is a tool call typed into the user-facing text where a structured `tool_use` block should be. In that case the turn ends normally, the tool never runs, and in an agentic loop the stray text remains in the history and affects later turns. Tool-heavy workloads such as search see it most.

*Question.* One of our integrations has to keep thinking off. What then?

*Reply.* Stay at `high` or below and add this one instruction, which mitigates both side effects:

```text
When you use a tool, you may say a brief sentence first. If no tool can express what the user asked for, say so instead of guessing. Do not include internal or system XML tags in your response.
```